Breathing, head turns and gestures appear in Seedance 2.0 video without being requested, according to the QuickDesign skill, which calls them natural micro-motion. For that reason, phrases like "static hold", "pulls back" and "slowly zooms in" stay out of every prompt the agent writes. This ban on camera-motion verbs is a rule of the skill's UGC video pipeline for talking-avatar videos.